A Claude Code Action pull request review run with `track_progress: true` is expected, according to the solutions guide, to produce its output in four steps:

1. Claude creates a tracking comment: "Claude Code is reviewing this pull request..."
2. It updates that comment with progress checkboxes as it works.
3. It posts detailed review feedback with inline annotations.
4. It updates the tracking comment to "Completed" when done.